No rejection arrives to warn you that a web automation request falls outside HIPAA coverage. A Messages API call that gives Claude members such as `navigate`, `read_page`, and `left_click` is not blocked over HIPAA status, although the feature behind those members is not covered under HIPAA readiness. That feature is the browser use tool on Claude Platform, added to the `tools` array as `browser_toolset_20260801`. Treat its "Not eligible" HIPAA status as the deciding fact, since an unblocked request tells you nothing about coverage.